`ContentType()`, `Filename()` and `Name()` are the methods that the Anthropic Go SDK looks for on a file upload's reader. Upload parameters in multipart requests have the type `io.Reader`, and the reader's contents are sent as a multipart form part. Without `ContentType()`, the part's content type is `application/octet-stream`. Without `Filename()` or `Name()`, its file name is empty. A file returned by `os.Open()` has `Name()`, and the SDK sends whatever follows the last `/` in its path, so `/path/to/file.json` goes out as `file.json`.